**Touching `tools` wipes my prompt cache. Any other way to expose an MCP server's tools late in a Claude conversation?**

There is, in beta on the Messages API. Put the server's connection details in `mcp_servers`, as for any MCP connector request. Then append a system-role message holding a `tool_addition` block that defines an `mcp_toolset` for that server:

```json
{
  "role": "system",
  "content": [
    {
      "type": "tool_addition",
      "tool": {
        "type": "tool_definition",
        "definition": { "type": "mcp_toolset", "mcp_server_name": "calendar" }
      }
    }
  ]
}
```

The tools of the server named `calendar` become available while the `tools` array stays as it was. Send the beta header `inline-tools-2026-09-15` plus one of `mcp-client-2026-09-15` or `mcp-client-2026-11-21`, after checking that your platform accepts it. Because the request uses the MCP connector, that connector's data retention terms continue to apply.